About 2 hours is the delay in either direction when sign-up from your connector (beta) changes state. Switching the **Continue with Claude** dialog box off goes through Anthropic support and takes roughly that long. Switching it on shows the dialog box to users within around the same time, and you should run a test from your listing the moment it's visible. The signal that this rollout is under way is the connector's status in the Claude Console reading **Live**.